**Asking more questions about the same data**

Files in the container and earlier messages carry over from one turn to the next within a Claude Managed Agents session. A user who has received an analysis can therefore go deeper on the same data without starting a new session. To do this in Python, keep the session ID, send it another `user.message` through the beta method `client.beta.sessions.events.send`, and read the reply by iterating over `client.beta.sessions.events.stream` once more.

```python
followup = "Break that down by month."
client.beta.sessions.events.send(
    session_id,
    events=[{"type": "user.message", "content": [{"type": "text", "text": followup}]}],
)
for ev in client.beta.sessions.events.stream(session_id):
    print(ev.type)
    if ev.type in ("session.status_idle", "session.status_terminated"):
        break
```